# How to Request a Chart with /create-viz

The create-viz skill belongs to the Data Analyst plugin in Anthropic's knowledge-work-plugins repository and builds charts with Python. These steps describe how to phrase a request.

1. **Start with the command and a data source.** The usage pattern puts the data source first, with chart type and extra instructions optional:

```
/create-viz <data source> [chart type] [additional instructions]
```

One example that names both a table and a chart type is:

```
/create-viz Query the orders table and create a heatmap of order volume by day-of-week and hour
```

2. **Decide between a static and an interactive chart.** By default the skill uses matplotlib with seaborn, its choice for static, publication-quality output. Mention "interactive" if you want hover, zoom and filter, and the skill switches to plotly.

3. **Say "presentation" if you need larger fonts and higher contrast.**

4. **Ask for several charts in one request if you need them.** A phrase such as "create a 2x2 grid of charts showing..." covers that case.

5. **Look in your current directory for the file.** The skill tells Claude to save the chart there as a PNG with a descriptive name and to display it to you.

6. **Use the code and the suggestions.** The skill also has Claude provide the code it used, so you can change it yourself, and suggest variations such as a different chart type, a different grouping or a zoomed time range.